"Something went wrong" is all that the operators of a podcast show-notes generator ever see on their dashboard. The developer wants separate labels for a faulty request, a wrong key and too much traffic, plus a status value for anything else.

The Claude API TypeScript SDK (`@anthropic-ai/sdk`) has typed error classes that map onto those labels. `Anthropic.BadRequestError` means a bad request, `Anthropic.AuthenticationError` means an invalid API key, and `Anthropic.RateLimitError` means the caller was rate limited and should retry later. Each one extends `Anthropic.APIError`, the base class, which carries a typed `status` field.

```typescript
import Anthropic from "@anthropic-ai/sdk";

function label(error: unknown): string {
  if (error instanceof Anthropic.BadRequestError) return "Bad request";
  if (error instanceof Anthropic.AuthenticationError) return "Invalid API key";
  if (error instanceof Anthropic.RateLimitError) return "Rate limited - retry later";
  if (error instanceof Anthropic.APIError) return `API error ${error.status}`;
  return "Other failure";
}
```

Because the three specific classes inherit from the base class, `status` is available on them too, and they are tested before it.